**Fields of a `compliance_review_item`**

A `compliance_review_item` represents one flagged message read through the beta Safety Cases API. Besides `type`, its top-level fields are `item_id`, `organization_id`, `created_at`, `content_expires_at`, `workspace_id`, `actor`, `user_profile_id`, `read_reason`, and `details`. A `read_reason` looks like `{"type": "safeguards_review"}`. Inside `details` are `type`, `message_id`, `model`, `content`, and `content_unavailable_reason`. Write your code to accept unfamiliar types in `actor`, `read_reason`, and `content_unavailable_reason`, since Anthropic can add more.